**Learning in time that a session is not being saved**

Carlos, a data scientist, once spent an afternoon in Claude Code on a shared machine whose disk had filled up. He discovered only the next day that the record of the conversation was gone, and he began pasting important exchanges into a notes file as insurance.

Claude Code 2.1.217 (July 21, 2026) added warnings so that transcripts were no longer lost silently. They cover two situations:

- Transcript writes are failing, for example because the disk is full.
- Session saving is off due to an inherited environment variable.

The warnings report the problem, and Carlos still has to deal with the cause, such as freeing disk space or checking the environment he launched from. Running `claude --version` tells him whether he has 2.1.217 or later.